Late one evening, a solo founder's requests from an example notebook start failing, and he can't tell whether he made a mistake or the service itself is having trouble. He wants to know where to look.

The Issue & Contribution Guidelines for Claude Cookbooks (anthropics/claude-cookbooks on GitHub) list three places for getting help. Documentation is at docs.claude.com. The Discord community is at anthropic.com/discord. API status is at status.anthropic.com. The status page speaks to his question about the service. The documentation is where the guidelines say API/SDK questions should be checked first, and Discord is where they send general help and suggest looking for faster community responses.